A value of 2 in this part of a citation means the third document you sent, because counting begins at 0. The count runs over every document block in the original Claude API request, including blocks placed in different messages. Applications use the number to tell which of several documents supports one of Claude's claims. It is the document index, supplied with each reference that the citations feature produces.